**Why an older Claude Code shows `Invalid input` for a path**

A maintainer who validates a plugin marketplace and sees `Invalid input` on an entry whose `source` is a relative path should check two things: whether the path starts with `./`, and which Claude Code version is running. Older releases had no specific wording for the missing prefix, so `claude plugin validate` fell back on its generic message. The dedicated text, `Invalid string: must start with "./"`, replaced it for this case, and the generic wording belongs to versions before v2.1.285.